`ElicitRequestFormParams` is the parameter type for a form-mode `elicitation/create` request in the Model Context Protocol (MCP) specification, version 2026-07-28. Elicitation means a server asking the user for additional information via the client. This type has three fields. `message` is a required string telling the user what information is being requested. `requestedSchema` is required and defines the form's fields. `mode` is optional, and `"form"` is its only value. The type is meant only for non-sensitive information.

```ts
interface ElicitRequestFormParams {
  mode?: "form";
  message: string;
  requestedSchema: {
    $schema?: string;
    type: "object";
    properties: { [key: string]: PrimitiveSchemaDefinition };
    required?: string[];
  };
}
```